Admin API availability depends on the type of Claude organization. Claude Console organizations and Claude Enterprise organizations can use it, while organizations on the claude.ai Team plan cannot. An individual Claude Console account can't create an Admin API key. Such an account must first set up an organization on the Organization settings page of the Claude Console, at `platform.claude.com/settings/organization`.